When a research assistant agent at a news outlet is taken out of use, platform administrator Dmitri likes to note which outside servers it was connected to and how its tools were set up. So far he has collected this by asking whoever built the agent.

For Claude Managed Agents, the beta Archive Agent endpoint of the Claude API (`POST /v1/agents/{agent_id}/archive`) returns the agent object, which carries both lists. In the example, the `mcp_servers` entry describes an MCP (Model Context Protocol) server by `name`, `type` (`url`) and `url`. The `tools` entry has `type` `agent_toolset_20260401`, a `configs` array and a `default_config`, which is enabled with an `always_ask` permission policy:

```json
{
  "mcp_servers": [
    {
      "name": "example-mcp",
      "type": "url",
      "url": "https://example-server.modelcontextprotocol.io/sse"
    }
  ],
  "tools": [
    {
      "configs": [],
      "default_config": {
        "enabled": true,
        "permission_policy": {"type": "always_ask"}
      },
      "type": "agent_toolset_20260401"
    }
  ]
}
```